**Safe to tell a customer they were turned down for EFS?**

*We marked a customer as eligible for Enterprise Frontier Safeguards (EFS), and `programs.efs` on their Claude Platform user profile is still `null`. Their account manager wants to send the bad news today.*

Hold that message. A `null` status doesn't say whether Anthropic declined the user profile. When Anthropic declines a marked profile, the status normally reads `rejected`.

Check two things first. Retrieve the individual profile without any beta whose name starts with `user-profiles-`, because some of those leave out `programs`. Then retrieve it with the `platform-efs-attestation-2026-11-05` beta and confirm that `policy_attestations` shows the mark. If the customer is marked and `programs.efs` is still `null`, ask your Anthropic account team.